# Troubleshooting: a Claude Code mod's hook seems to have no effect

A mod is a Claude Code plugin that hooks events. These entries cover cases where a hook is written but the expected result doesn't appear.

## Claude still follows the old section text or tool description

**Cause:** The `prompt.section` or `tool.describe` hook returned new text without `breakPromptCache: true`. For a system prompt section or a tool loaded upfront, Claude then keeps the text saved with the conversation until a compaction or a new conversation. Authors who tested from v2.1.299 until v2.1.321 saw the change arrive on the next turn.

**Fix (v2.1.321 or later):** Make the hook run again and add the field.

```js
$.ui.invalidate('prompt.section');
// returned from the prompt.section hook:
return { text, breakPromptCache: true };
```

For a description, call `$.ui.invalidate('tool.describe')` and return `{ description, breakPromptCache: true }`. Expect the next turn to be slower and more expensive, because the prompt cache starts over.

## A telemetry hook never runs on a Team or Enterprise login

**Cause:** The session loads the built-in guard, and a user installed the mod. On Claude Code v2.1.328 or later, the `telemetry.log` hook of such a mod doesn't run in those sessions.

**Fix:** Ask the organization's administrator to install the mod as theirs.

## A resumed subagent ignores the model the hook chose

**Cause:** On v2.1.299 or later, `agent.spawn` also fires when a finished or stopped subagent is about to run again. For those runs Claude Code disregards a changed event passed to `next`, including a different `model`.

**Fix:** The model can't be swapped this way, but the run can be refused with `{ deny: reason }`. The subagent then stays as it was. If a `SendMessage` call asked for the run, its result for Claude is `a plugin declined the resume:` followed by your reason.